`memory_sync_interval` is the setting on the Python SDK's `EnvironmentWorker` that tunes how often the local memory directory is reconciled with the server's copy of the memory store. As used in the docker-memory demo of anthropics/claude-quickstarts, the worker reconciles every 15 seconds, and it checks whether a sync is due after each tool call. Separately from this periodic schedule, the worker performs one more reconcile when the session reaches a clean end.